**Q: New here. When did Claude Code get a way to list its to-do items, and to edit the memory files I've imported?**

Both came in Claude Code 1.0.94. That release added the `/todos` command, which lists the current todo items. It also extended the `/memory` command to allow direct editing of all imported memory files.

One more change in 1.0.94 affected people running Claude Code through Vertex: it added support for global endpoints. The changelog attaches a condition to this, as the global endpoint support applied to supported models only.